# Pre-launch checklist for a Rust service that calls Claude

Work through these items before shipping a service built on the Anthropic Rust SDK. The SDK is in beta, so expect that a minor release before 1.0 may break your code.

**1. Decide how long a call may take.** With no setting, a request times out after 10 minutes. If that is too long, `timeout()` changes it for the whole client or for one call:

```rust
let client = ClientBuilder::from_env()
    .timeout(Duration::from_mins(1))
    .build()?;

let message = client
    .messages()
    .create(params)
    .timeout(Duration::from_secs(20))
    .await?;
```

**2. Find every list call.** A list method gives back one page of results, not the full set. Wherever the service needs all items, confirm that `auto_pager()` is present, as in `client.models().list(ModelListParams::new()).auto_pager()`. Each `try_next().await?` on the pager produces one more item, and the SDK fetches further pages when it needs them.

**3. Prove that debug logs can be switched on.** The SDK writes its logs through the `tracing` crate, and seeing requests and responses takes two things. The program must install a subscriber, the component that receives log output, for example with `tracing_subscriber::fmt::init()`. The process must also run with `RUST_LOG=anthropic=debug`. Start the service once with both in place and check that the traffic appears.

**4. Confirm tracing, if you use OpenTelemetry.** Spans are opt-in. Run `cargo add anthropic --features opentelemetry-0_33` to enable the Cargo feature, and register a tracer provider in your application code, since that step belongs to the application. The SDK then sends that provider one span for every request. The docs.rs reference for `telemetry` shows how to set it up.